Order and completeness both matter in the message that follows a Claude response with tool calls. If the response called two custom tools and the `wait` tool from async tools, the next message in the Claude Messages API request starts with three `tool_result` blocks, and any user text comes after them. Skipping one of the three breaks the rule, and so does placing a sentence ahead of the results. Either mistake returns the 400 error `` `tool_use` ids were found without `tool_result` blocks immediately after ``.